Up to 16 destination hosts can be named for a vault credential whose secret the Anthropic Terraform provider should have substituted into outbound requests. Valid forms are a bare hostname such as `api.example.com`, an IPv4 address such as `192.0.2.1`, and a wildcard starting with `*.` such as `*.example.com`. An entry containing a URL, port, path or IPv6 address is not accepted. These hosts go in the `allowed_hosts` list under `auth.environment_variable.networking.limited` of `anthropic_beta_vault_credential`.

```terraform
networking = {
  limited = {
    allowed_hosts = ["*.example.com", "192.0.2.1"]
  }
}
```